**A user flipped our app's "answer briefly" setting mid-chat. I'd normally regenerate `system`. Is that still the way on Claude Fable 5.2?**

Regenerating the top-level `system` prompt is an edit, and Claude Fable 5.2's preserved thinking ties every earlier thinking block to the prompt that produced it. Append a system message after a user message instead:

```json
{"role": "system", "content": "Answer briefly from now on."}
```

In the Claude API this message carries system-prompt authority, so it is as strong as a re-rendered prompt. It joins the record that later thinking blocks are checked against and invalidates nothing, so keep replaying it with the transcript. The plain form needs no beta on Claude Fable 5.2; only `clear_at` and the tool-change blocks (`tool_addition`, `tool_removal`) require one.